Tomás, a freelance developer, worries that an automated upgrade of a client's OpenUI5 app will land as one huge change that he cannot partly undo. He also wants to know what the automation leaves unfinished. UI5 Modernization, a claude.com marketplace plugin for modernizing SAPUI5 and OpenUI5 applications, addresses both points in its five-phase workflow.

Each phase commits separately for easy rollback, so Tomás gets changes divided by phase in his git history. At the end, a final report documents any issues that require manual attention, which tells him where his own work begins. He starts from a UI5 project with `ui5.yaml` and a clean git working directory, both of which the plugin requires, runs `/modernize-ui5-app`, and then reads the commits and the report.